**Meeting minutes: scoping refusal handling for a Claude Mythos research tool**

**Background.** The tool uses Claude Mythos 5.2, 5.1 and 5. The group reviewed where classifier refusals, responses in which a safety check declines a request, are listed for these models.

**Item 1: all three versions in the Messages API.** Outside the Claude API, the platforms that name all three are Claude Models on Google Cloud and Microsoft Foundry (hosted on Anthropic). Claude Platform on AWS and Microsoft Foundry (hosted on Azure) name none.

**Item 2: Anthropic managed or Google managed.** Refusal coverage gives no reason to prefer either Google Cloud option. Each shows the Messages API as Available for twelve models: the three Claude Mythos versions, Claude Fable 5.2, 5.1 and 5, Claude Opus 5.6, 5.5 and 5, Claude Sonnet 5.6 and 5.5, and Claude Haiku 5.5. Microsoft Foundry (hosted on Anthropic) matches them model for model.

**Item 3: Bedrock.** Each platform names two versions. Claude Mythos 5.1 is common to both, Amazon Bedrock pairs it with Claude Mythos 5, and Amazon Bedrock (bedrock-runtime) pairs it with Claude Mythos 5.2.

**Item 4: Managed Agents.** Classifier refusals for Managed Agents are listed, in beta, on the Claude API and Claude Platform on AWS only. The Bedrock, Google Cloud and Microsoft Foundry platforms list just the Messages API. The beta covers an identical nine models on both platforms: Claude Fable 5.2, 5.1 and 5, Claude Opus 5.6, 5.5 and 5, Claude Sonnet 5.6 and 5.5, and Claude Haiku 5.5. Claude Mythos is not among them.

**Action.** Write the refusal check against the Messages API, testing for `stop_reason` set to `refusal`.